**Adding a secret to a vault and seeing what it holds (Managed Agents)**

Every secret in a Claude Managed Agents vault (an Anthropic-managed credential store, available in beta) is addressed through the vault that contains it. The shared path is `/v1/vaults/{vault_id}/credentials`, and the HTTP method decides what happens there. A `POST` stores a new secret and is the CreateCredential operation. A `GET` returns the list of credentials in that particular vault and is the ListCredentials operation.